**Decision guide: which Claude plan covers the artifact you need?**

Artifacts are the documents, decks, designs and other work that Claude builds beside a conversation, each on a shareable page. What you can make depends on your plan, so start from the result you want.

| You want | Feature | Plans |
|---|---|---|
| A document | Claude Docs | Every plan, including Free |
| A slide deck | Claude Slides | Every plan, including Free |
| A design | Claude Design | Every plan, including Free |
| A spreadsheet | Claude Sheets (in beta) | Paid plans |
| A shared board | Claude Whiteboards (in beta) | Paid plans |
| A dashboard | Claude Data | Paid plans |
| An artifact that saves entries | Saving entries | Paid plans |
| An artifact connected to your tools | Connecting to tools | Paid plans |
| Claude Motion | Claude Motion (in beta) | Team and Enterprise |

"Paid plans" means Pro, Max, Ultra, Team and Enterprise.

**Free is enough** if you want to ask Claude for an artifact and your work consists of docs, decks and designs.

**A paid plan is needed** once spreadsheets, whiteboards or dashboards enter the picture. The same applies to two capabilities that are not kinds of artifact: saving entries in an artifact and connecting an artifact to your tools.

**Team or Enterprise is needed** for Claude Motion. Paying for Pro, Max or Ultra does not add it.

Three of these features carry a beta label: Claude Sheets, Claude Whiteboards and Claude Motion.